A vulnerability manager at a telecom provider keeps hearing that patches take too long, and the proposed cure is always for engineers to hurry. She suspects the engineers aren't where the time goes.

Michael Moore, Anthropic's Cybersecurity Lead, offers a way to check in "Seven security projects for defenders to start now" (December 2026). His first step for shortening vulnerability and patch timelines is to take the last 20 critical vulnerabilities and map where the time went between disclosure and a verified fix in production.

The key is to split that time in two. One part is the hours spent working. The other is the days spent waiting for an owner, an approval, a test environment, or a maintenance window. For each of her 20 cases, the manager can log working hours and note which of those four waits added days.